Outcomes is a Claude Managed Agents feature that entered public beta on May 6, 2026. The developer writes a rubric, a description of what success looks like. A separate grader then checks the agent's output against that rubric, working in its own context window. The grader says what needs to change, and the agent takes another pass at the work.